**I'm connecting a Video SDK session to Zoom RTMS. I assume my first signaling message needs a `session_id` field in place of `meeting_uuid`?**

Not in the low-level RTMS example from the Zoom plugin in Anthropic's knowledge-work-plugins repository. Its handshake always uses the `meeting_uuid` field, which carries either the meeting UUID or the Video SDK session ID. The message goes out when the signaling socket opens:

```javascript
signalingWs.send(JSON.stringify({
  msg_type: 1,
  protocol_version: 1,
  client_id: process.env.ZOOM_CLIENT_ID,
  meeting_uuid: idValue,          // Works for both meeting_uuid and session_id
  stream_id: rtms_stream_id,
  signature: signature,
  media_type: 9  // AUDIO(1) | TRANSCRIPT(8)
}));
```

Message type 1 is the handshake request. Note that the stream's ID travels under the key `stream_id` in this message.